Paid search, paid social, retail media and PPC (pay-per-click) are brought together "in one agent," according to a Claude marketplace listing. Amazon PPC and Walmart Connect make up the retail media part, LinkedIn serves business-to-business lead generation, and Facebook Ads Manager, Instagram and TikTok carry paid social. Google Ads and Bing Ads handle search and shopping, with ChatGPT Ads as a further channel. The plugin described is the Adspirer Ads & Performance Marketing Agent.